When you have turned on `--nested-model-access` for a Claude Code self-hosted runner (v2.1.327 and newer) but want to know why a session's commands weren't given access to call the model with `claude -p`, look in the runner's log. The runner records the reason next to the text `nested model access NOT OPENED`. Runners execute Claude Code cloud sessions on your hosts within self-hosted environments, a Team and Enterprise public beta.

```bash
grep "nested model access NOT OPENED" /var/log/claude-runner.log
```

The path is whatever you passed to `--log-file`.